An event planner has several browser tabs open, one for each venue she is considering, and the job takes many steps across all of them. In half an hour she leaves her desk for the train, and she would like to go on discussing the work from her phone.

Claude in Chrome, the product that lets Claude act inside the browser, fits both needs. According to Anthropic, a user can give it a multi-step task that runs across tabs, so the work need not stay on one page. The conversation can also continue outside the browser panel, in Claude's desktop, mobile, and web apps.

At her desk, she describes the whole task to Claude in Chrome. On the train, she opens the Claude mobile app and keeps the same conversation going. The desktop and web apps offer that option as well.